**Do I need to resolve `~` and relative paths in my hook?**

*I'm guarding a directory with a PreToolUse hook in Claude Code. Could Claude slip past it by writing the path with a tilde or relative to the working folder?*

No, not for the file tools `Write`, `Edit`, and `Read`. For those three, the `tool_input.file_path` delivered to a PreToolUse hook (which runs before the tool call is processed) is always an absolute path. Claude Code expands `~` and relative paths before any hook runs, so a different spelling of that kind reaches your hook as the full path and can't dodge the match.

Separators are the thing you still have to handle. On Windows the absolute path uses backslashes, so convert them before comparing against a pattern written with forward slashes, such as `/src/`.